Benchmarking performance, sizing a market, choosing a vendor and shaping strategy are tasks that IDC customers can carry out in Claude with IDC's own intelligence behind the answers. The material involved is proprietary to IDC Research (IDC): its forecasts, its market data and its research. What supplies that material is IDC Quanta, IDC's AI-powered platform for technology intelligence.